"Daily brief" is the name of the deployment in the daily-brief quickstart of the anthropics/claude-quickstarts repository, which runs on Claude Managed Agents. A deployment says which agent runs, where and when. In the frontmatter of `agents/daily-brief/deployment.md`, it refers to its agent and its environment by relative file path: the `agent` field points to `./agent.md`, and the `environment_id` field points to `./environment.yaml`.

```yaml
name: Daily brief
agent: ./agent.md
environment_id: ./environment.yaml
```